# Worked example: preparing a fork for the Claude plugin directory

Suppose a team called Harborline forks another organization's plugin, which the Claude plugin directory already lists as `log-search`. The directory permits forks, so the work lies in the identity fields of the manifest, `.claude-plugin/plugin.json`.

**First attempt: keep `log-search`.** A fork that retains the upstream name is held for a reviewer under **Fork uses the upstream project’s name**. A hold allows submission, but an Anthropic reviewer reads the version before it can go live. In this case another rule also applies: a name already used by another organization's plugin blocks submission with **Name is taken**.

**Second attempt: `Log-Search` or `logsearch`.** Neither helps. The directory treats names that differ only in capitalization or punctuation as identical, so the block remains.

**Third attempt: a close look-alike.** A name that merely resembles the listed one is held with **Name may be confused with an existing listing**.

**Final choice: `harborline-triage`**, built on the team's own name.

The team then replaces the inherited `displayName` and `author.name`. Either field, like the name itself, causes a hold when it could be mistaken for an existing plugin, publisher, connector, or well-known brand belonging to someone else. For `author.name` the finding reads **Publisher name may be confused with another**, and a brand collision reads **Name matches a known brand**. The new values use a single writing system with no look-alike letters or invisible characters, because breaking that rule is a block and not a hold.

Last, the team sets `description`, `author`, and `version`. Leaving any of them unset would produce only a warning. With the name fixed ahead of submission, the team raises `version` on every later release.